Some apps that use OAuth 2.0 have no secure place to keep a client secret; these are called public clients. The security extension made for them is Proof Key for Code Exchange, abbreviated PKCE and said aloud as "pixy". Developers working on Zoom integrations with Claude can find it explained in `skills/oauth/concepts/pkce.md`, part of the OAuth skill of the Zoom plugin, which sits among the partner-built plugins in Anthropic's anthropics/knowledge-work-plugins repository on GitHub.